On an old laptop in a ski resort's office, a cron job starts an agent each dawn to write the snow report. When someone closes the lid, no report appears. In summer, the developer comments the line out and hopes to remember it in December.

Scheduled deployments in Claude Managed Agents (beta) run an agent on a recurring cron schedule, so the laptop drops out of the picture. The feature consists of deployments and deployment runs, reached in the SDK through `client.beta.deployments.*` and `client.beta.deployment_runs.*`. The SDK sets the `managed-agents-2026-04-01` beta header on those calls.

Pause is supported, which covers the summer months without deleting anything. The feature also includes auto-pause, worth checking if reports stop arriving. For spending control, scheduled deployments have deployment budgets.